**I use `--dangerously-skip-permissions`. Does the desktop app have an equivalent, and does it really let everything through?**

The equivalent in Claude Desktop's Code tab is the **Bypass permissions** mode, settings key `bypassPermissions`. It skips most permission prompts, though not all safeguards. Checks can still stop the actions that no mode auto-approves, and they can stop desktop actions such as deleting a session. Archiving a session, by contrast, does run.

Use this mode only in sandboxed containers or VMs. On Pro, Max, and Ultra plans you have to enable it in settings first, while on Team and Enterprise plans organization policy controls it. Cloud sessions don't offer it.